**MCP sampling: what to use instead**

Sampling, the Model Context Protocol (MCP) client feature for requesting LLM completions through the client, was deprecated as of protocol version `2026-07-28` and is scheduled for removal. New implementations should integrate directly with LLM provider APIs. MCP does not define a replacement for requesting completions through the client, so there is no successor feature inside the protocol to migrate to.